Whether ChatGPT cites a user, how much search volume a keyword has, and where the user ranks on Google are three questions grouped under one heading in the Claude marketplace: "Shows where you stand on Google and in AI answers". The heading belongs to the listing of Opus Growth, an advertising plugin that claims to show all three.